The `k12-lesson-plan-creation` skill, from the anthropics/k12-teacher-skills repository, includes a check after it renders Word documents with this command:

```bash
bash scripts/render_all.sh lesson.json "$OUTPUT_DIR"
```

Claude is told to list `$OUTPUT_DIR`, the output directory, and confirm that each document has both a `.docx` file and an `.html` file. If either one is missing or tiny, the skill says to run the script again.